**I'm a bit nervous, honestly. If I connect my email, could Claude Cowork just start sending messages on my behalf without checking?**

Not in the default setting. Claude Cowork has two permission modes. The default, "Ask before acting," makes Claude pause for your okay before each action that touches the outside world, such as sending an email, posting a message, or sharing a file. The other mode, "Act without asking," skips those pauses, so Claude would send or post without stopping for you. Switch to "Act without asking" only for tools and tasks you trust. If you leave the default in place, you approve each outgoing email before it goes.